A continuity checker for TV writers loads a season of scripts into one request. On Claude Opus 4.1, the code catches a 400 error whenever the job is too large, removes an episode, and tries again. After moving to Claude Opus 5.6, some jobs that used to trigger the retry go straight through.

The two models treat the context window limit differently. Without the `model-context-window-exceeded-2025-08-26` beta header, Claude Opus 4.1 returns a 400 error when the input plus `max_tokens` exceeds the window. Claude Opus 5.6 accepts the request as long as the input fits.

The limit can now appear in the response instead. A Claude Opus 5.6 response that fills the window stops with the stop reason `model_context_window_exceeded`, so the checker should run its remove-an-episode logic on that stop reason. In Java and PHP the parameter is `maxTokens`, and in C# and Go it is `MaxTokens`.